Does Claude obey all of an old process checklist or none of it? The maintainer of a Claude-powered agent that refactors mobile app code wants one verdict, so she can keep or drop the whole checklist while lowering cost.

A single verdict is unlikely. An engagement census, which counts in existing transcripts the artifacts each instruction demands and subtracts the prompt's own mentions, typically gives a mixed picture. In one measured case, a forced-reasoning ritual counted zero everywhere, while a plan-file instruction was engaged in 17 of 20 runs.

She should therefore give each checklist item its own count. Items near zero are ignored text that is nearly free while cached, and deleting them saves nothing. Items with high counts generate real actions and deserve a closer look. The 17-of-20 result came from another app's eval, so her own transcripts have to supply her numbers.